**Q: I run lots of Cowork tasks for the same product launch and keep re-explaining the background and re-adding the same files. Is there some way to keep it all together?**

Use a project. In Claude Cowork, projects group related tasks into a persistent workspace. Each project has its own files, links, context, instructions and memory.

For your launch, you could set up one project that holds the relevant files and links, along with instructions about how you want the work done, and organize the launch tasks inside it. A different area of your work can go in a separate project with its own files, instructions and memory. Because the workspace is persistent, it stays in place beyond any single task.